**Q: I came across something called Pixeltable in the Claude marketplace. What is it for?**

Pixeltable is a plugin listed in the Claude marketplace on claude.com, and its purpose is to help you build multimodal AI applications. It does this using Pixeltable's declarative table framework, in which an application is built from tables and computed columns. The plugin's listing sums it up this way: "Build multimodal AI applications with Pixeltable -- tables, computed columns, embedding search, UDFs, tool-calling agents, and 25+ AI provider integrations." UDFs there stands for user-defined functions. The plugin comes with two specialist agents, a Pipeline Architect and a Debugger, and two slash commands, `/scaffold` and `/add-provider`.